Idle time, which a self-hosted Claude Managed Agents server measures against an idle limit for a session's `/workspace` volume, can keep counting while the session's agent is paused. A session that is past the limit can lose `/workspace` soon after the agent is unpaused. An administrator can reset the idle time first, with an update session request that changes nothing.